Out of habit, the author of an astronomy club's observing-guide generator throws an exception at the first sign of trouble. Whenever the Claude Managed Agents session reports an error, the Java program exits and stops listening for the rest of the guide.

A session error is not the end of the session. Work can stay open after `event.isSessionError()` returns true, so the loop should report the error and move on to the next event. The exits belong elsewhere: on termination, or on an idle event whose stop reason is not `requires_action` (the session waiting on the client).

```java
try (var stream = client.beta().sessions().events().streamStreaming(session.id())) {
    for (var event : stream) { // needs Java SDK 3.3.0 or later
        if (event.isSessionError()) {
            System.out.println("\n[Error]"); // no break here
        } else if (event.isSessionStatusIdle()) {
            if (!event.asSessionStatusIdle().stopReason().isRequiresAction()) break;
        } else if (event.isSessionStatusTerminated()) {
            break;
        }
    }
}
```